**Q: Several of us rotate MCP tunnel tokens, and a month later nobody remembers why a given rotation happened. Can I attach a note when I call the Admin API rotation endpoint?**

Yes. `POST /v1/organizations/tunnels/{tunnel_id}/rotate_token` accepts a body parameter named `reason`, which is free text recorded for audit and captured as operational context. It is optional, its type is string or null, and its maximum length is 1024. A request body could look like this:

```json
{
  "reason": "Scheduled quarterly rotation"
}
```

You can leave it out and still rotate the token. This Rotate Tunnel Token endpoint is deprecated, with `/v1/tunnels` on the Claude API as its replacement, and it will be removed after a migration window.